A print shop's proofing assistant gets its workload identity from a commercial SPIFFE product, so the `spire-agent` command is unavailable. Its developer still wants to test Claude API access in a sensible order.

The check for Workload Identity Federation comes in two steps, and the first happens before any Anthropic SDK integration. Fetch a JWT-SVID, the signed token that carries the workload's identity. SPIRE users get it directly from SPIRE Agent; with another implementation, use its CLI or its Workload API client. Decode the payload and confirm that three claims match what the federation rule expects:

- `iss` is the OIDC Discovery Provider URL registered as the federation issuer.
- `sub` is the workload's SPIFFE ID.
- `aud` contains `https://api.anthropic.com`.

The JWT-SVID spec does not mandate `iss` or `iat`, and Anthropic requires both, so the product must be configured to populate them. The second step is to run a sample SDK request.